The host that receives a request from the Anthropic CLI (`ant`) can be changed in two ways. One is the `ANTHROPIC_BASE_URL` environment variable. The other is given on the command line of the call itself, as in this example that lists models from `https://api.anthropic.com`, and it is the global flag `--base-url`.

```sh
ant models list --format json --base-url https://api.anthropic.com
```